# How the Zoom Plugin Catalogues Webhook Events

The Zoom plugin is a partner-built Claude plugin in the GitHub repository anthropics/knowledge-work-plugins, made for planning, building and debugging Zoom integrations. One of its skills deals with webhooks, the event notifications that Zoom sends when something happens to a meeting, user, recording or similar resource. The skill's reference file, `references/events.md`, sorts these events into four groups: meeting events, recording events, user events and webinar events.

Every name in the catalogue has the same two-part form, `resource.action`. The part before the dot is the kind of thing affected, and the part after it is what happened. One example from each group shows the pattern:

- `meeting.started`: a meeting began.
- `recording.completed`: a recording is ready for download.
- `user.created`: a user was created.
- `webinar.ended`: a webinar finished.

The user group illustrates how one resource gathers several actions. It has five events. Three of them, `user.created`, `user.updated` and `user.deleted`, report that a user was created, changed or deleted. The other two, `user.activated` and `user.deactivated`, report activation and deactivation. Deactivation and deletion therefore arrive under different names, and an integration can treat them separately.

The event name travels inside a JSON object with three top-level fields. The `event` field holds the name itself, for example `meeting.started`. Next to it, `event_ts` holds a number, which is `1234567890` in the reference's sample. The third field, `payload`, holds the details of the event. A receiving program reads `event` to learn which group and action it is dealing with, then turns to `payload` for the specifics.